Ask of each signed-in account: would you give Claude its data, and would you let Claude act in it? When either answer is no, that login doesn't belong in the browser your driver operates. For the beta browser toolset in Anthropic's Python and TypeScript SDKs, settle this, and write a URL policy too, before going beyond a throwaway browser. In practice it comes down to picking a browser profile with no such account signed in.